**Which Zoom AI Companion features can I reach programmatically, and how?**

The AI Companion Integration guide in the Zoom plugin of Anthropic's knowledge-work-plugins repository gives an access route for each feature. Meeting summaries come through the Zoom REST API, and so do conversation archives. Meeting transcripts also use the REST API, specifically its Cloud Recording part. For real-time transcripts you need the RTMS SDK, which handles live transcript streaming during meetings. AI controls inside a meeting are reached through the Meeting SDK. The one exception is the AI Companion Panel: the guide marks its API access as limited, with the method listed as archive only.